**Q: Can I attach a changelog-style note when uploading a new plugin with the Claude Plugins API, and will anybody actually see it?**

Yes. Create Plugin (`POST /v1/organizations/plugins`) has an optional form-data field called `release_notes`, a string of up to 5,000 characters. The text is stored with the version being created, which for this endpoint is the Plugin's first version, and claude.ai displays it in the version history. Send it in the same `multipart/form-data` request as the `files[]` parts, or leave it out if you have nothing to record. The Plugins API is available to Claude Enterprise organizations only, and not to organizations with HIPAA readiness enabled.